**Code review: a script that lists versions of a Claude Managed Agents agent**

The submitted Bash script had its operator run the `ant` CLI command `ant beta:agents list`, copy an agent ID by hand, and paste it at a prompt. It also redirected only stdout to its log.

**Comment 1: remove the manual copy.** `ant` is built to work with ordinary shell tools. On a list endpoint, `--transform id --raw-output` yields bare IDs, one on each line, so `head` can take the first:

```bash
FIRST_AGENT=$(ant beta:agents list --transform id --raw-output | head -1)

ant beta:agents:versions list --agent-id "$FIRST_AGENT" --format jsonl
```

The first line stores an agent ID in a variable. The second passes it to `--agent-id` and prints that agent's versions. If you later need to act on every ID, the same output feeds `xargs` directly.

**Comment 2: the log misses failures.** On an API error, `ant` writes the method, URL, response status, and then the response body to stderr. Nothing of that reaches a log that captures only stdout. Redirect stderr too, and treat exit code 1 as the failure signal.

**Comment 3: shape errors with the error flags.** `--transform-error` and `--format-error` are the counterparts of `--transform` and `--format` for error responses. Don't assume that the log entry will always be short, though: when the `--transform-error` path finds no match, the complete response body is printed.